**`hasTrustDialogAccepted` in Claude Code's `~/.claude.json`**

`hasTrustDialogAccepted` is an entry under a project's `projects` key in `~/.claude.json`. Setting it to `true` resolves Claude Code's "this workspace has not been trusted" warning in non-interactive mode with `-p`, where no trust dialog is shown. Use the exact `projects` key that the message prints, as in this example:

```text
projects["/Users/you/project"].hasTrustDialogAccepted: true
```

If you can work interactively, the other fix is to run `claude` in the directory and accept the trust dialog.